An administrator is enabling a CI pipeline's access rule for a new "research" workspace. An older rule of his, tied to one workspace, never required adding the pipeline's service account anywhere, so he expects to skip that step again.

The difference lies in how each federation rule is enabled. In the Claude API, a federation rule binds an external OIDC identity to Anthropic and mints an OAuth access token for its target, scoped to a single workspace. If the rule is enabled through `workspace_ids` or `applies_to_all_workspaces`, the target service account must be a member of that workspace. Membership in the default workspace is implicit, but "research" needs real membership. Rules carrying only the legacy `workspace_id` binding do not enforce the requirement, which explains the older rule. He should make the service account a member of "research".